During the feature check of a migration from Claude Models on Google Cloud (Anthropic managed), you compare your code against what the destination offering leaves out. A `fallbacks` parameter in your requests is one thing to flag, since it asks for server-side fallback and Claude Models on Google Cloud (Google managed) has no support for that. The replacement to adopt there is the client-side fallback pattern.